An analytics vendor enabled its Claude federation rule for all workspaces. A job built on the Claude SDK authenticates with `ANTHROPIC_WORKSPACE_ID` set, but a shell job using the `ant` CLI doesn't, even after an engineer adds `--workspace-id`.

In Workload Identity Federation, `ANTHROPIC_WORKSPACE_ID` is required for the token exchange only when the rule is enabled for all workspaces or for more than one. That applies to `org:admin` rules too, although the `org:admin` endpoints ignore the workspace binding afterward.

The two clients handle the value differently. Unlike the SDK, the `ant` CLI passes `ANTHROPIC_WORKSPACE_ID` into the exchange only through a federation profile, and `--workspace-id` never reaches the exchange. The engineer should give the CLI a federation profile that sets `workspace_id`, then select it by setting `ANTHROPIC_PROFILE` to the profile's name. A rule enabled for just one workspace doesn't need the workspace ID.